**Code review: dependency setup for services that call Claude in Microsoft Foundry**

A pull request adds build dependencies to three services, written in Java, Go and C#. The Java and Go services will authenticate with Microsoft Entra ID.

**Java.** The submitted Gradle file has one line:

```kotlin
implementation("com.anthropic:anthropic-java:3.27.0")
```

*Reviewer:* The Foundry artifact is missing. A Java project declares both:

```kotlin
implementation("com.anthropic:anthropic-java:3.27.0")
implementation("com.anthropic:anthropic-java-foundry:3.27.0")
```

Maven builds use the same two artifacts under the group `com.anthropic`. Because this service uses Entra ID, please also add the Azure Identity library, `com.azure:azure-identity`, at its latest version on Maven Central.

**Go.** The setup script runs:

```bash
go get github.com/anthropics/anthropic-sdk-go/v2/foundry
```

*Reviewer:* That is the right package for Foundry. Entra ID authentication needs a second command:

```bash
go get github.com/Azure/azure-sdk-for-go/sdk/azidentity
```

**C#.** The script runs:

```bash
dotnet add package Anthropic.Foundry
```

*Reviewer:* Approved. This is the install command for Foundry support in C#.

**README.** The draft lists the Azure CLI as a mandatory prerequisite for using Claude in Foundry.

*Reviewer:* Please mark it optional. Developers who want a Microsoft Entra ID token from the terminal can install it and run `az account get-access-token`, but the platform does not list it among the required items.